**Q: No website yet. I assume a redesign plugin like Website Redesign & Landing Page Design is useless to me until I have one?**

That assumption is mistaken. The plugin works from a link, but the link does not have to point to a site you own. Its listing in the Claude marketplace addresses your situation directly: "No site yet? Link a page you like." You pick an existing page that appeals to you and give Claude its address as the starting point. The plugin's website-redesign component lists this use too, since it covers making a website like one the user links as well as a landing page for a business.